**Two events for one brokered token mint**

Seeing a pair of `ccr_agent_proxy_anthropic_oidc_token_minted` events in Anthropic's Compliance API feed does not always mean two tokens were issued. When a mint goes through the Claude Tag mint broker, the broker files a report and the Claude Code agent proxy writes a record of the same mint. The pair shares a bare UUID for the mint attempt, which never maps to more than one issued token. Mints that bypassed the broker have no such value. The field that links the pair is `mint_jti`.